**Can someone show me a full working request that lets Claude Tag sessions reach example.com? And once it's allowed, they can POST to it too, right?**

This beta Claude API call creates a Bundle Domain, a network rule for the sessions that can use a Bundle:

```bash
curl https://api.anthropic.com/v1/organizations/claude_tag/bundles/$BUNDLE_ID/domains \
    -H 'Content-Type: application/json' \
    -H 'anthropic-version: 2026-10-21' \
    -H 'anthropic-beta: experimental-claude-tag-2026-10-21' \
    -H "Authorization: Bearer $ANTHROPIC_API_KEY" \
    -d '{"action": {"type": "allow"}, "match": {"hosts": ["example.com"]}}'
```

POST is not included. With no `methods` or `ports` sent, the allow covers only `GET`, `HEAD`, and `OPTIONS` on port 443, and it stops other methods that only the environment allowed. To cover `POST`, list it in `match.methods`, or set `methods` to null for every method. In an Anthropic-hosted environment, the rule doesn't apply to Claude's fetch tool or to GitHub API requests and Git operations.